**Do batch results come back in the order I submitted them?**

*My C# code keeps a counter while reading Claude batch results and uses it to index into my original list of prompts. That's safe, right? First in, first out?*

No, position isn't reliable. Results from the Message Batches API can arrive in any order, so the third item you read may belong to any request in the batch. Match on `item.CustomID` instead. In the Anthropic C# SDK every result item carries it, and it identifies the request by the `CustomID` you set at creation, such as "req-1".

```csharp
await foreach (var item in client.Messages.Batches.ResultsStreaming(batch.ID))
{
    Console.WriteLine($"Result for {item.CustomID}");
}
```

Replace the counter with a lookup of your prompts keyed by `CustomID`.